An error from a wrapped MCP tool in Claude Managed Agents (beta) does not always mean that the server reported a failure. The self-hosted sandbox worker posts the server's response as a custom tool result, and some MCP content has no counterpart in that format, so it shows up as an error. Content in this category includes audio blocks and resource links.